A code-review product lets customers launch an agent against their repositories. When a customer starts a job on the wrong branch, support staff ask an engineer to log in to the server and kill the container by hand. The team wants a cancel button instead.

Their agent uses a Claude Managed Agents (beta) self-hosted environment, which offers a stop call for a single work item:

- SDK: `client.beta.environments.work.stop(work_id, environment_id=)`
- REST: `POST /v1/environments/{id}/work/{work_id}/stop`
- CLI: `ant beta:environments:work stop`

In Python, the button's handler could be:

```python
import anthropic

client = anthropic.Anthropic()

def cancel(work_id, environment_id):
    return client.beta.environments.work.stop(
        work_id, environment_id=environment_id
    )
```

The call needs both the work item's ID and the environment's ID, and it returns `work.state`. As a control-plane call, it uses `x-api-key` rather than the environment key, carries the `managed-agents-2026-04-01` beta header, and is made from outside the worker host.